Midway through a refund task, Noor's support agent looks inside a skill's folder on a Model Context Protocol (MCP) server and finds a script that was not there when the skill was loaded. As the host's developer, she is tempted to let the model open it.

SEP-2640, the MCP Skills Extension (Final, created 2026-04-23), prohibits this. The host holds the skill's entry, whose `resources` manifest lists each file with its digest. If `resources/directory/read` shows a file absent from that manifest, the host acting under the held entry MUST NOT read it and MUST NOT surface it to the model as a file of the skill. An unlisted file is a verification failure, exactly as a digest mismatch is.

Noor's host should compare directory results with the manifest. The new script becomes readable only after refreshing the entry with `skills/get`, which revokes any persisted content-bound approval.